**Q: We're on a `3.0.0-alpha` MCP tunnel chart. I figure that's close enough to 3.0.0 to use the normal upgrade steps. Will we lose our domain?**

The normal steps don't fit, because a `3.0.0-alpha` release of the chart uses different values and image names. Contact your Anthropic account team for the steps before you create a token or upgrade.

Your domain survives. A Claude Enterprise tunnel upgraded from alpha keeps its ID, domain, and connectors, which differs from a tunnel marked "This is a beta tunnel," where replacement brings a new domain. The upgrade can cut long calls, though, so account for that when you choose a time. Once the tunnel runs release 3.0.0 or later, subsequent upgrades follow the standard procedure.